**My research worker in Managed Agents has web search turned on. I figured the lead doesn't need web tools then. Right?**

It needs them if it is going to check sources itself. In a Claude Managed Agents (beta) multiagent session, each agent's tools come from that agent's own config. A research lead that verifies sources therefore enables `web_fetch` and `web_search` explicitly in its own `agent_toolset_20260401` entry. In the Python SDK, pass this when creating the lead with `client.beta.agents.create(...)`:

```python
tools=[{"type": "agent_toolset_20260401",
        "default_config": {"permission_policy": {"type": "auto"}},
        "configs": [{"name": n, "enabled": True} for n in ("web_fetch", "web_search")]}],
```

The `default_config` here holds only `{"permission_policy": {"type": "auto"}}`, and `configs` switches on the two web tools by name.